A Criminal Law student's notes on each opinion run to three pages, nearly as long as the excerpt he was assigned. He needs a sense of how much each part should contain.

The default template of the case-brief skill in Anthropic's claude-for-legal law-student plugin gives targets. Facts take two to four sentences and cover only those the court relied on. Procedural posture, meaning how the case reached this court, takes one sentence. The issue is the question the court answered, phrased as a yes/no question. The holding is one sentence giving yes or no plus the rule. Reasoning is the court's logic, and the template says "This is where the law is"; it takes three to five sentences. The rule is the portable takeaway he would put in his outline.